An archivist's digitization project hands an agent thousands of scanned letters to catalogue and then leaves it alone. The developer estimates ten hours of unattended work and wants to know whether the job will run straight through.

It won't if the agent is a Managed Agents session on Claude Platform on AWS, the Anthropic-operated Claude service reached through AWS. There a session can run autonomously, meaning with no user events, for at most 6 hours. At that point it needs reauthentication. This limit is one of three Managed Agents differences from the first-party Claude API.

Continuing is simple: sending any user-role event to the session lets it go on. For a ten-hour cataloguing job, the developer's application has to plan on sending such an event instead of starting the session and walking away.